The head of communications at a mid-sized consultancy handles the articles and posts that go out under her managing partner's name. Drafts are scattered across folders, and she wants one tool that works with Claude to keep that material organized.

Content Studio, a plugin from TechWolf, is listed on the Claude plugin marketplace at claude.com/marketplace/plugins/content-studio. According to its listing, it is a "content studio for managing thought leadership content with a visual editor, Claude Code skills, and utility scripts." Her partner's posts and articles fall under that description. The skills cover setup, brainstorming, writing and performance review. She can get the plugin from the listing page with the "Add to Claude" button, which opens in a new tab.